**Hidden comments on attestations**

A hidden comment is a comment stored with an attestation that the Security posture page in claude.ai does not show. Some organizations cannot save comments because of their data-handling settings. A comment saved before those settings applied stays stored with its attestation, but the page hides it. Nobody in the organization can read it on the page, in the report downloaded from the page, or through the Compliance API.